**Q: Every time Claude Code makes a new git worktree, my `.env` is missing and the app won't start. How do I get it copied over?**

Worktrees are fresh checkouts, so untracked files like `.env` are missing by default. Add a `.worktreeinclude` file to your project listing the gitignored files that Claude Code should copy from your main repository into each new worktree. Its patterns use `.gitignore` syntax:

```
.env
```

A file is copied only when two conditions both hold: it matches a pattern in `.worktreeinclude`, and it is also gitignored. If `.env` matches the pattern but isn't gitignored in your repository, it won't be copied, so check that first if the file still doesn't appear.